**Moving from a client secret to a client assertion**

*My Python Sign in with Claude app sends `client_secret` today. Once we have a JWT from our identity provider, do I add it next to the secret?*

Swap them instead. A client assertion (the short-lived JSON Web Token from your identity provider) takes two fields, and `client_secret` is what an app with a secret sends in their place:

```python
JWT_BEARER = "urn:ietf:params:oauth:client-assertion-type:jwt-bearer"

fields = {
    "client_assertion_type": JWT_BEARER,
    "client_assertion": jwt,  # the JWT from your identity provider
}
```

That gives three patterns. An app using an assertion sends `client_assertion_type` and `client_assertion`. An app with a client secret sends `client_secret` and omits that pair. A public client has no assertion and leaves both fields out. These field names belong to a beta service and can change.